**How long can a quote inquiry sit with the customer before Claude for Manufacturing calls it stale, and can we change that?**

The setting is called RFQ staleness: the number of business days an inquiry may wait on the customer before it counts as stale. Claude for Manufacturing starts from a default of 5 business days and labels it "default, not plant-set" until the plant supplies its own number. The `MFG_RFQ_STALE_DAYS` variable also overrides it, in the same way as the plugin's rate variables. In the plant context, an unchanged default is recorded like this:

```markdown
- **RFQ stale after:** 5 business days (default, not plant-set)
```